A technology journalist is building a timeline of how large companies put AI coding agents into production. For the audio streaming entry, she needs the date, the system involved and how much the agent does without a person steering it.

Anthropic's case study on Spotify answers all three. Spotify integrated the Claude Agent SDK into its Fleet Management infrastructure in July 2025. Fleet Management is the framework Spotify introduced in 2022 for applying code changes across many repositories at once, and the Claude Agent SDK is a collection of tools for building agents on top of Claude Code.

The integration took the form of a background coding agent. It operates autonomously from a natural language prompt to a merged pull request, so engineers describe a change in plain text rather than writing a transformation script for it.